**Comparison: IRC health data review before and after the Claude-built dashboard**

Most health facilities that the International Rescue Committee (IRC) supports are run by national ministries of health, so the IRC can't control what data is collected or how. In its Burkina Faso pilot of Claude Enterprise, the IRC left collection alone and changed only visualization, using an offline HTML dashboard. Anthropic's customer story on the IRC reports these differences.

| Aspect | Before | With the dashboard |
|---|---|---|
| Time span reviewed | One month at a time, which made multi-month trend analysis impossible | Trends analyzed across multiple months |
| Indicators behind strategic planning | Two or three | All core indicators |
| One program user's analysis and slides for senior management | A full day | Under 30 minutes |
| Data collection at Ministry of Health facilities | Existing methods | No changes |

The last row explains how Kristy Crabtree, the IRC's global lead of technology for programs, framed the gain. The underlying numbers were already in the IRC's hands. "One of the most exciting parts of this is that it's going to let us turn data we already had but couldn't visualize into something we can actually use to make the decisions that we want to make," she said.

Crabtree also declined to treat speed as the whole result. In her account, the lesson from Burkina Faso is not simply that AI can make analysis faster. She attached two conditions: AI paired with local expertise and with appropriate safeguards can help teams turn existing information into earlier action, which strengthens how programs respond to the needs of the people and communities they serve.